**Worked Example: Onboarding New Hires with the Oneteam Connector for Claude**

Oneteam, an Employee Experience platform, presents its Claude connector as suited to onboarding new hires, keeping frontline teams informed, spinning up training, and turning platform data into clear reports, all from the conversation. This example follows a manager who uses it for onboarding and training.

1. **Look at the structure.** The manager asks Claude which organisations they belong to and how one of them is arranged. `list_my_organisations` and `get_organisation_structure` cover this, with the structure made up of communities, teams and function groups.

2. **Add what is missing.** The new hires need groups that do not exist yet. Claude can create communities, teams and function groups in bulk, and `create_organisation_structure` is the tool for it.

3. **Bring people in.** With `invite_user`, Claude invites the new members by email. The connector also lets it assign them to communities and function groups.

4. **Build the training.** The manager requests an academy course, which can hold content modules and quiz modules (`create_academy_course`). Later edits to modules and screens go through `update_course_module`, and `translate_course` puts the course into other languages.

5. **Follow progress.** Some time later the manager asks who is done. `get_academy_progress` tracks completion in four states: starting, progressing, finished and overdue. The view can be organisation-wide or per course, and it reaches down to individual users.

6. **Review the course.** Claude lists and inspects courses with `list_academy_courses` and `get_academy_course`, and reads learner feedback with `get_course_feedback`.